Henrik, a student, has a function that computes a result and prints it to his terminal. He wants Claude to receive that answer when it calls the function, and he isn't sure what shape to hand back.

On an MCP server built with the MCP TypeScript SDK (plain JavaScript works too), each tool has a handler, the last argument to `registerTool`. The handler runs when Claude calls the tool and returns an object with a `content` array. Whatever is in `content` is the tool result that Claude reads. The `roll_dice` handler in Anthropic's quickstart "Build your first MCP server for Claude" returns one text block:

```js
async ({ sides, count }) => {
  const rolls = Array.from({ length: count }, () => 1 + Math.floor(Math.random() * sides));
  const total = rolls.reduce((a, b) => a + b, 0);
  return { content: [{ type: 'text', text: `Rolled ${count}d${sides}: [${rolls.join(', ')}] total=${total}` }] };
}
```

Henrik moves his printed string into the `text` field.